**Claude Desktop is in the main Applications folder on our Macs. Exactly what permissions does a user need to update it there?**

For Claude Desktop for macOS installed in the system folder, `/Applications`, a user needs administrator access together with write permissions to all of the following:

- `/Applications`
- `Claude.app`
- all contained files

Write permission on the folder alone doesn't meet the requirement, since the app and the contained files must be writable as well. By contrast, a copy of Claude Desktop installed in the user folder, `~/Applications`, can be updated by its user without administrator privileges.